**Anyone have a bare-bones values file for the MCP tunnel chart in manual mode? Also, where do I get the defaults to edit?**

Pull the defaults from the Anthropic Helm chart for MCP tunnels (Claude Platform, research preview):

```bash
helm show values \
  oci://us-docker.pkg.dev/anthropic-public-registry/charts/mcp-tunnel \
  --version 2.1.0 > values.yaml
```

Manual provisioning, where you supply the token and certificates yourself, needs five settings in that file:

```yaml
setup:
  enabled: false

external:
  tunnelTokenSecretName: mcp-tunnel-token
  serverCertSecretName: mcp-tunnel-cert

gateway:
  config:
    tunnel_domain: YOUR_TUNNEL_DOMAIN_HERE
    routes:
      docs: http://docs-mcp.internal:8080
      search: http://search-mcp.internal:8080
```

The first disables the setup component, and the two `external` keys name the Secrets you created. Replace the domain placeholder with your tunnel's domain, and list your own upstream MCP servers under `routes`.